A company gateway might accept Claude API requests while calling its models `corp-claude-opus` and `corp-claude-sonnet`. Agents on a self-hosted Claude Managed Agents server keep naming Claude API IDs, and a line such as `claude-opus-5-6: "corp-claude-opus"` in `inference.gateway.model_map` supplies the gateway's name. For the address, `inference.gateway.url` takes the Messages route in full, like `"https://llm-gateway.example.com/v1/messages"`, without a `{model}` placeholder. These settings go with `provider: gateway` and `format: anthropic-messages`.